**Zoom's official Video SDK framework sample repositories**

videosdk-web-sample, videosdk-react, videosdk-vue-nuxt-quickstart and videosdk-nextjs-quickstart are official Zoom Video SDK samples under github.com/zoom, as listed in the Zoom plugin's framework-integrations guide. videosdk-web-sample covers vanilla JS/TS on `master`. videosdk-react covers React on `main`, and videosdk-vue-nuxt-quickstart covers Vue/Nuxt on `main`. videosdk-nextjs-quickstart serves both Next.js routers, with an `app-router` branch for the App Router and a `pages-router` branch for the Pages Router.